**Commands and Scheduled Agents in the Commercial Counsel Plugin: A Comparison**

The Commercial Counsel plugin in Anthropic's claude-for-legal repository works in two modes. Interactive commands run when a user invokes them, for the times when someone is working a matter. Scheduled agents run on a schedule and cover what moves while the user is not looking. There are three agents: renewal-watcher, deal-debrief and playbook-monitor.

Three of the interactive commands handle these jobs:

| Command | What it does when invoked |
|---|---|
| `/commercial-legal:review [file]` | Reviews a vendor agreement, NDA or SaaS subscription against the team's playbook |
| `/commercial-legal:renewal-tracker` | Shows what is renewing in the next 90 days and when the cancel-by deadlines are |
| `/commercial-legal:escalation-flagger` | Routes an issue to the right approver by matching it to the escalation matrix, and drafts the ask |

The agents differ in what they watch and in what starts them:

| Agent | Watches | Action | Default cadence |
|---|---|---|---|
| renewal-watcher | The renewal register | Posts what is coming up in the next 90 days, with red-flag escalation for cancel-by windows in 0–13 days | Weekly (Monday) |
| deal-debrief | Recently signed agreements | Looks for playbook deviations and prompts the attorney to log context while memory is fresh | Weekly (Monday) |
| playbook-monitor | The deviation log | Proposes playbook updates when a clause has been overridden 5+ times in a rolling 12-month window | Data-triggered, after each deal-debrief |

Renewals appear in both modes: the renewal-tracker command reports the 90-day view on request, and renewal-watcher posts it weekly by default. The playbook-monitor agent is also paired with a command, because users step through its pending proposals with `/commercial-legal:review-proposals`.